Devon is sketching the sign-in flow for an accounting platform's MCP server. Each client firm has its own hostname, and he plans to settle how users authenticate first and decide how to list the server in Claude later.

Those two decisions are linked. For a server whose address changes per customer, such as `{tenant}.mcp.example.com`, the fitting choice is a single Anthropic directory listing with a URL pattern, where each user enters their own URL when connecting. Picking a URL pattern limits which authentication options the server can use, so Devon should check the options for servers with per-customer URLs before committing to a design. The same choice carries two further conditions: the listing can't be published until it has the **Verified** label, and Claude doesn't transfer files for it.